Suppose a client called ExampleClient, version 1.0.0, needs the weather for New York from a Model Context Protocol (MCP) server that offers a `get_weather` tool. Speaking protocol version 2026-07-28, it puts the tool name in `params.name`, the city in `params.arguments.location`, and its protocol version, client info and capabilities in `params._meta`. The message goes out under the method `tools/call`:

```json
{"jsonrpc": "2.0", "id": "call-tool-example", "method": "tools/call", "params": {"_meta": {"io.modelcontextprotocol/protocolVersion": "2026-07-28", "io.modelcontextprotocol/clientInfo": {"name": "ExampleClient", "version": "1.0.0"}, "io.modelcontextprotocol/clientCapabilities": {}}, "name": "get_weather", "arguments": {"location": "New York"}}}
```